**How much can crm-autopilot join in a single Salesforce query?**

Parent lookups and one level of child subquery. The Salesforce reference file for `crm-autopilot`, a skill in Anthropic's small-business plugin, says arbitrary joins cannot be done in one read. It describes SOQL, the query language used for these reads, as covering two shapes.

The first is a parent lookup, such as contact → account or opportunity → account. The second is a single level of child subquery, such as an opportunity's contact roles:

```sql
SELECT Id, (SELECT ContactId, Role FROM OpportunityContactRoles) FROM Opportunity WHERE Id = ...
```

Anything wider than that takes two reads, and the skill's report is meant to say so when it happens.